**How a Claude Platform change reaches an application**

A platform change takes effect in one of several ways, and the way determines when a developer has to act. Four changes from December 2026 illustrate the range.

Some features start when a request asks for them. Images from MCP tools, launched in beta for the MCP connector on December 18, 2026, work this way. A request that sends the `mcp-client-2026-11-21` beta header lets Claude receive the images a tool returns, and the response places them in the `mcp_tool_result` block.

Other changes come with a new model. Claude Sonnet 5.6 launched on December 21, 2026, with a warning that code built for Claude Sonnet 5.5 can break on it. Turning thinking off was one example, and editing a conversation's system prompt, tools, or earlier messages was another. The developer picks the moment of the switch and should finish the Claude Sonnet 5.6 migration checklist beforehand.

A third kind rolls out gradually. On December 18, 2026, Anthropic announced that Git-synced updates to organization-owned plugins can wait for a content scan while members stay on the version they have. Organizations receive this over time, and Plugins API code that equates the newest version with the served version needs updating.

The last kind happens on Anthropic's servers. The same day's notes said that TLS certificates for the Claude API, Claude Console, and claude.ai were changing to P-384 keys. Most clients are unaffected. A client or proxy that uses TLS 1.2 without P-384 has to enable P-384 or, as recommended, TLS 1.3, which the Claude API will require in the future. Teams that pin Anthropic's certificates should review their pins.